**Checking a move between clouds for a fishing-forecast app**

A fishing-forecast app sends Claude Opus 4.5 a fixed reasoning allowance through the Claude API, and its developer is weighing a move to another cloud.

The setting is extended thinking (`budget_tokens`), a deprecated feature whose model list varies by platform:

- **Claude API:** available on Claude Mythos Preview, Claude Opus 4.5 and Claude Haiku 4.5; deprecated on Claude Opus 4.6 and Claude Sonnet 4.6.
- **Amazon Bedrock and Microsoft Foundry (hosted on Azure):** Claude Haiku 4.5 only.
- **Amazon Bedrock (bedrock-runtime), Claude Platform on AWS, Claude Models on Google Cloud (Anthropic managed or Google managed), Microsoft Foundry (hosted on Anthropic):** available on Claude Opus 4.5 and Claude Haiku 4.5; deprecated on Claude Opus 4.6 and Claude Sonnet 4.6.

For Claude Opus 4.5, the third group works and the second doesn't. Claude 4.7 and later models return a 400 error.